Managed MCP Servers is a setting on the Previews page of a Databricks workspace, and a Databricks workspace admin must turn it on before the Databricks connectors are added to Claude. A second prerequisite applies only to workspaces that restrict incoming IP addresses: there, the admin also needs to allow Claude's IP addresses. A Claude organization owner should ask for these steps before starting the connector setup.